A repair company's supplier is out of the capacitor that was ordered and offers a compatible one instead. The owner would want to hear about it, since the part ends up inside a customer's unit.

The inventory-planner skill in Anthropic's small-business plugin warns against quietly accepting a vendor substitution. A different part number going onto a customer's equipment is the owner's call and sometimes a warranty question, never a shipping detail. The skill's bad example is a vendor swapping a compatible capacitor, the order being updated, and nothing being said.

Instead, the skill tells Claude to report the substitution, give the part numbers both ways (the original and the replacement), and state the effect on cover, meaning how long stock will last, if the owner rejects the swap. The owner then decides.